Season-long chats in a crop-planning tool for small farms eventually grow too big, so the backend counts tokens before each Claude API call and drops the oldest messages until the history fits. Once a chat hits that ceiling, every reply is slower to begin.

The cause is how often the prompt cache restarts. Trimming on the client each turn alters content that was already sent, so the cache restarts each turn as well.

Two server-side options shrink history at a lower rate of restarts. Context editing clears older content and restarts the cache only when a clear happens. Server-side compaction summarizes and restarts the cache only when it does so. With context editing, each clear should remove enough at once to be worth its restart. The developer should also check on an eval that Claude still recalls what the farmer said earlier.